**Q: What is Taokeh, and who is it for?**

Taokeh is accounting software for Malaysian small businesses. It covers double-entry books, invoicing, stock, payroll and SST, so a small company can keep its accounts, bill customers, track stock and run payroll in it. Its entry in the Claude marketplace sums it up as "Accounting and payroll for Malaysian small businesses." That entry offers a connector, an integration that links Claude to one Taokeh company. Through the connector, Claude reads the company's live books and files drafts that a person approves in Taokeh. Taokeh accounts are at taokeh.my.